How long two middleware functions should apply decides how they are passed in the Anthropic Python SDK. A middleware function runs code around the SDK's HTTP requests. If both belong on the client from the start, put them in a list at creation: `Anthropic(middleware=[first, second])`. If both are wanted for just one request, give one argument per function to the existing client: `client.with_middleware(first, second)`. The second form produces a client copy. Leave that copy unclosed, since its HTTP client is the one that the original client also uses.

```python
client = Anthropic()
message = client.with_middleware(first, second).messages.create(
    model="claude-opus-5-6",
    max_tokens=1024,
    messages=[{"role": "user", "content": "Hello, Claude"}],
)
```